Budgets, forecasts and audit workpapers often span several sheets, and people who work on them may need to learn how the file is organized, find its errors or add to it. Those three needs are what make a multi-sheet model a good match for Claude in Excel, with ASC 606 revenue model validation being just one use case.